Urgency rises when a defect has returned after a corrective and preventive action (CAPA) was closed, and when a customer already has parts. The claude-for-manufacturing plugin's supplier-caused flag contract treats the returning defect as materially more serious than a first occurrence, and it calls the second situation an escape. Both alter the urgency with which `supplier-quote-request` responds to the flag from `root-cause-capa`. In the payload they appear as `recurrence: recurrence_prior_capa_failed` and `escape_occurred: true`.